Background agent sessions in Claude Code have updated to a new Claude Code version in the background since version 2.1.163. As a result, opening one of these sessions after an update no longer waits on a cold restart. That release also changed `claude agents`: dispatching from its state-grouped view now starts the session in the directory that the agent view was opened from.